At a game studio, developers open pull requests early and push dozens of small commits before the work is ready. Kenji, an Owner of the studio's Claude organization, wants automated feedback but not a fresh round after every tweak to a half-finished branch.

Code Review, the Anthropic-hosted service that reviews pull requests through the Claude GitHub app on Team and Enterprise plans, lets the Owner decide when it runs. It has three timing options:

- Once when a PR opens
- On every push to the PR
- Only when someone comments `@claude review`

The third option suits Kenji's studio. A developer finishes the branch, comments `@claude review` on the pull request, and the review runs then. A team that opens only finished pull requests might choose the first option, and a team that wants each revision checked would choose the second.